**`anthropic-workspace-id` and the regional endpoint on Claude Platform on AWS**

`anthropic-workspace-id` tells Claude Platform on AWS which workspace an inference or resource request targets. Its value is `wrkspc_` followed by an alphanumeric identifier:

```text
anthropic-workspace-id: wrkspc_01AbCdEf23GhIj
```

The header has to be paired with the correct endpoint. Each workspace is bound to one AWS region, so a workspace created in `us-west-2` can be accessed through the `us-west-2` endpoint and no other.